**How to page through every skill with curl on the Claude API**

List Skills (`GET /v1/skills`, in the beta part of the Claude API reference) returns skills in pages, so a complete inventory can take several requests.

**1. Send the first request.** Put your API key in the `ANTHROPIC_API_KEY` environment variable and pass it as a bearer token:

```bash
curl https://api.anthropic.com/v1/skills \
    -H 'anthropic-version: 2026-10-21' \
    -H "Authorization: Bearer $ANTHROPIC_API_KEY"
```

**2. Pick a page size.** With no `limit` in the query, a page holds up to 20 results, which is the default. Any value from `1` to `1000` is allowed, and a larger value means fewer round trips for a long list.

**3. Read both response fields.** The body contains `data`, the array of `BetaSkill` objects on this page, and `next_page`, which is a string token or `null`. Save the contents of `data` before moving on.

**4. Ask for the next page.** When `next_page` holds a string, copy it into the `page` query parameter of the next call. Here the token is stored in `NEXT_PAGE`:

```bash
curl -G https://api.anthropic.com/v1/skills \
    --data-urlencode "limit=100" \
    --data-urlencode "page=$NEXT_PAGE" \
    -H 'anthropic-version: 2026-10-21' \
    -H "Authorization: Bearer $ANTHROPIC_API_KEY"
```

**5. Stop at `null`.** Repeat steps 3 and 4 until a response comes back with `next_page` set to `null`. That value signals that no more results are available. The `page` parameter takes a token handed back by a previous response, so the value always comes from `next_page` and is never a page number that you count yourself.